**Who is on which team in Sentry**

To learn each member's role in a Sentry organization, call `GET /api/0/organizations/{org}/members/`; to see members together with linked team info, call `GET /api/0/organizations/{org}/users/`. One team's membership and assigned projects are found under a path that starts with `teams/` rather than `organizations/`. A new team is made by posting `{"name","slug"}` to `/api/0/organizations/{org}/teams/`, which also lists teams. The sentry-api skill in Anthropic's claude-tag-plugins repository gives the per-team sub-paths as:

```
GET      /api/0/teams/{org}/{team}/members/
GET/POST /api/0/teams/{org}/{team}/projects/
```